**The `type` field in Claude Code MCP server entries**

In a JSON entry for a Model Context Protocol (MCP) server, leaving out `type` makes Claude Code read the entry as a stdio server. An entry that contains a `url` while lacking `type` is therefore a configuration error. Claude Code skips that server and reports:

```
MCP server "<name>" has a "url" but no "type"; add "type": "http" (or "sse" / "ws") to this entry
```